An engineer testing her company's accounting setup creates a fifty-cent bill and wants to know how a price range is expressed when searching the ledger for its payment. She isn't sure whether it should be a list or two separate arguments.

In the TRES `transaction` query, as the `tres-invoice-bill-matching` skill of the TRES Finance plugin for Claude Code describes it, the filter `children_FiatValue_Between` takes a string of two comma-separated numbers, in the form `"<low>,<high>"`. The range is a fiat window around the bill's or invoice's `origAmount`, for example `±20%`. For a $0.50 bill it is:

```
children_FiatValue_Between: "0.4,0.6"
```

A second filter, `children_Amount_Between`, also exists. The skill tells Claude to use it as an additional filter only when the fiat price can't be trusted, as with pre-priced historical assets.